Asking an HR question in plain language, running a report, or pulling team data are all tasks that HR professionals can carry out inside Claude against their Justworks account, according to a listing in the Claude marketplace. The listing's own wording is "Ask questions in plain language, run reports, and pull team data instantly." That description belongs to the Justworks Official MCP Server, which the listing presents as made for people who work in HR.